To show when a plugin agent should trigger, its description includes worked cases made of a context, a user message, an assistant reply and a commentary giving the reason:

```markdown
<example>
Context: User is about to merge a PR
user: "Review this before I merge"
assistant: "Let me run a comprehensive review using the code-reviewer agent."
<commentary>
Pre-merge review benefits from the agent's structured analysis process.
</commentary>
</example>
```

Below the frontmatter, Markdown text states the role and then covers "Your Core Responsibilities", "Analysis Process" and "Output Format". This layout is that of the `code-reviewer` sample in the create-cowork-plugin component schemas of Anthropic's anthropics/knowledge-work-plugins repository.